The inventory-planner skill in Anthropic's small-business plugin includes a sample message for an order that comes in under a vendor's minimum. It ends by giving the business owner three choices:

```
Ferguson's minimum is USD 1,000. The order as sized comes to USD 888.
Clearing the minimum means one more case — 40 filters, USD 148, about 10 extra
days of stock at the 4.1/day rate.
Order the extra case, hold the order until the next item comes due, or
split it across two vendors?
```

The figures come first and the question last, so the owner makes the choice with the cost of the extra case already stated.